# Checklist: before the first `/voice` on a new machine

Work through these items when setting up voice dictation, the Claude Code feature that turns speech into prompt text.

- [ ] **A claude.ai account is the active sign-in.** `/voice` isn't available otherwise. Seeing `/voice needs a Claude subscription` or `/voice isn't available with <provider>` while signed out of claude.ai means running `/login`.
- [ ] **No other credential overrides it.** An `ANTHROPIC_API_KEY` or `ANTHROPIC_AUTH_TOKEN` value, an `apiKeyHelper` setting, or a third-party provider wins over the claude.ai sign-in. Remove it and restart Claude Code.
- [ ] **The sign-in is usable.** `Voice mode needs a Claude.ai account` shows up when Claude Code can't find a usable claude.ai sign-in at the time `/voice` runs or a recording starts. `/login` signs you in again.
- [ ] **The organization allows dictation.** `Voice mode is disabled by your organization's policy` comes from an administrator policy. The organization administrator is the person who can confirm whether dictation is available.
- [ ] **The terminal may use the microphone.** For `Microphone access is denied` on macOS, open System Settings → Privacy & Security → Microphone and enable the terminal app. On Windows, open Settings → Privacy & security → Microphone and allow microphone access for desktop apps. On both systems, finish by running `/voice` again.
- [ ] **WSL has the PulseAudio backend for SoX.** WSLg, which dictation in WSL requires, sends audio through PulseAudio and provides no ALSA device. If you see `Voice mode could not find a working audio recorder in WSL`, run:

```
sudo apt install sox libsox-fmt-pulse
```

Installing only `sox` is not enough in WSL. It pulls in the ALSA backend, and with no `/dev/snd` device that backend cannot record.